A solo developer pastes the same four release steps into Claude Code every Friday. She wants them saved, but production must never be touched until she says so. A Claude Code skill that Claude can't run automatically does this. Its `SKILL.md` looks like this:

```yaml
---
name: deploy
description: Deploy the application to production
disable-model-invocation: true
---

Deploy $ARGUMENTS to production:

1. Run the test suite
2. Build the application
3. Push to the deployment target
4. Verify the deployment succeeded
```

`$ARGUMENTS` expands to the arguments she passes when invoking the skill. Because of `disable-model-invocation: true`, Claude Code blocks the call if Claude tries to run the skill when her message doesn't include `/deploy` as a separate word with no punctuation attached. To release, she runs `/deploy` herself.